# On-call runbook: the recovery clock for failed EFS writes

Use this runbook when a Google Cloud Storage bucket that holds Sealed Safety Data for Enterprise Frontier Safeguards (EFS, beta) stops accepting Anthropic's writes.

## Detection

The alarm is a lack of new objects under `slab/`. Neither an email nor the bucket's status should be trusted to report the outage. As soon as you notice a failure, notify the Anthropic account team and begin the repair.

## Deadlines

Anthropic retries a write that fails. The times below count from the request that produced the data, not from the moment you noticed.

| Time | Meaning |
| --- | --- |
| About 46 hours after the request | Have the bucket restored by now, or the data can be lost. |
| By about 72 hours after the request | Anthropic stops retrying and deletes the data. |

Deleted data can't be recovered by anyone, and it doesn't go to Anthropic-managed storage. Keep every workspace on the bucket during the repair, because taking one off can also lose the data.

## Repair

Identify what changed, then take the matching action.

1. **Grants or settings were changed.** Apply the setup file again with the same values, and check that the plan destroys nothing.
2. **A custom role was deleted.** Run `gcloud iam roles undelete` within 7 days. An apply doesn't bring the role back.
3. **A key version was disabled.** Run `gcloud kms keys versions enable`. If the version is scheduled for destruction, run `restore` first.
4. **The cause is something else.** Contact the Anthropic account team.

The 7-day limit on undeleting a role is longer than the 46-hour window for the data, so work to the shorter deadline.